**Zero and positive values of `ttlMs`**

`ttlMs`, the millisecond cache hint in a Model Context Protocol (MCP) `DiscoverResult` (the answer to `server/discover` in version 2026-07-28), has two defined cases. At 0, the response SHOULD be considered immediately stale, and the client MAY re-fetch every time it needs the result. At a positive value, the client SHOULD consider the result fresh for that many milliseconds, counted from when it received the response.

```json
"ttlMs": 0
```